Writing out 200 detailed test cases for `feature_list.json` takes the initializer agent several minutes in the first session of the Autonomous Coding Agent Demo, found under `autonomous-coding` in anthropics/claude-quickstarts. Someone watching may think the program has stalled, but its README describes the delay as normal. The sign of activity to look for is output of the form `[Tool: ...]`. This situation is covered in the README's troubleshooting list under the heading "Appears to hang on first run".